# Which check does your Agent Skill need now?

You have optimized a skill's `description`, the `SKILL.md` frontmatter field that an agent reads when deciding whether to load the skill, and you have saved the chosen version. Three checks are available, and they answer different questions.

**"Does it trigger at all the way I expect?"** Type a few prompts into your agent manually and watch whether it loads the skill's `SKILL.md`. This is a quick sanity check. Keep in mind that agents typically consult skills only for tasks beyond what they can handle alone, so a simple one-step request may not trigger a skill even when the description matches.

**"Will it work on phrasings I didn't tune for?"** Write 5-10 new queries and feed them to the trigger eval script, which runs each prompt through the agent and records whether the skill was invoked. Include both should-trigger prompts and should-not-trigger prompts, each labeled accordingly. This is the more rigorous test. The queries must be fresh: since they played no part in optimization, they give an honest reading of whether the description generalizes. A description tuned against particular phrasings can overfit, working for those prompts and failing on new ones.

**"Is the skill's work any good?"** Neither trigger check answers this, because both look only at whether the skill was activated. Once triggering is reliable, move on to evaluating output quality: set up test cases, grade the results and iterate.

| Question | Check |
|---|---|
| Quick confirmation of triggering | A few manual prompts |
| Generalization to unseen prompts | 5-10 fresh queries through the eval script |
| Quality of what the skill produces | Test cases, grading, iteration |